**I'm embedding Zoom meetings in a web app and want HD video plus virtual backgrounds. Someone told me both depend on a shared-memory browser feature. Is that right?**

Yes. The feature is SharedArrayBuffer, a web API for shared memory in JavaScript. The Meeting SDK Web reference in the partner-built Zoom plugin, part of Anthropic's knowledge-work-plugins repository, lists six features that require it:

- 720p (HD) video sending
- 1080p video for webinar attendees
- Gallery view of up to 25 videos
- Virtual backgrounds
- Background noise suppression
- Sharing tab audio (Chrome/Edge)

Both of the features you want, HD sending and virtual backgrounds, are on that list.